When a Claude API application spends its time waiting for long responses to finish generating, the output side is the place to look. One option is to prompt for briefer answers. The other is to turn to structured outputs. The Claude Cookbook's latency optimization notebook files both options under output token management, a lever that it keeps separate from input token management, which deals with what each request sends.